Native Git, bundles, and MLOps/MLflow appear together as additional coverage in a Claude plugin marketplace listing from Oracle, after the governance features, in the phrase "plus native Git, bundles, and MLOps/MLflow". The listing belongs to a Claude Code plugin for Oracle AI Data Platform (AIDP) named the Oracle AI Data Platform Workbench Engineer Agent.